**Raising or lowering effort once a conversation is under way**

Suppose a chat with Claude Sonnet 5.6 has handled a hard analysis at `high` effort and the remaining turns are simple follow-ups that you want to run at `low`. Changing the level at that point, partway through the conversation, calls for a specific feature. It is a beta capability, available on supported platforms, and its name is per-message effort.